**Which files prove that a background eval round really finished?**

*I'm new to `/claude-api hillclimb`. I figured the "done" notification was all the proof I needed.*

The notification tells you that the runner exited, and you should confirm the outcome on disk before trusting it. Two checks in the round's `vN/` directory do that:

1. `vN/results.jsonl` has N×R rows, covering N cases at R repetitions each.
2. `vN/summary.json` exists.

With 40 cases and 3 repetitions, for example, you expect 120 rows. Finding 112 means the run is short, and the fix is to re-launch the same command. Resume is idempotent per (case, rep), so it continues from where it stopped. Regenerate `report.html` and report the score only after the checks pass.